**Design note: steering Claude Tag by asking**

Claude Tag lets a team work with Claude inside its workspace channels. The person who made a request, or anyone else on the team, can shape how Claude works just by asking. The controls act at different time scales.

*Within one task: the plan.* On a bigger task, Claude shows its plan first. People can adjust the approach before the work is done, and they can redirect Claude while it works. A team asking for a long draft, for instance, can change the outline at the plan stage.

*Across tasks: remembered corrections.* When someone tells Claude to do something differently, Claude remembers it for next time. The effect accumulates, so Claude fits the channel better the longer the team works with it.

*Over time: schedules.* A task can be placed on a schedule so that it runs on its own, as with a Monday morning recap. It continues until someone stops it.

*For the channel as a whole: proactivity.* Proactivity means how readily Claude acts without being tagged. The range goes from only replying when tagged to acting on its own. The setting is per channel, so one channel can keep Claude to tagged requests while another lets it take more initiative. To change it, ask Claude in that channel. The exception is a channel where an admin has locked the setting, because asking Claude changes it only when it is unlocked.